If someone at Anthropic views a prompt, a completion or data embedded directly in an input that your organization sent through the Claude API (`api.anthropic.com`), an `anthropic_access` event can show it. The same holds for Claude Code running with an API key, whose traffic is treated as Claude API traffic. Generating those events on the Compliance API Activity Feed is what it means for a surface to be covered by Access Transparency, which must be enabled for the organization or workspace.